**`@JsonTypeName` on a tool class (Anthropic Java SDK)**

Placed on a tool class, `@JsonTypeName` supplies the tool's name directly, and the Anthropic Java SDK uses the annotation's value as written. Without it, the name is the class's simple name converted from camel case to snake case, so `S3Upload` becomes `s3upload` and `GetWeather` becomes `get_weather`. This applies to classes passed to `addTool()` on the beta `MessageCreateParams` builder. Tool calls carry the chosen name, and `toolUseBlock.name()` returns it.

```java
@JsonTypeName("s3_upload")
static class S3Upload {
    public String bucket;
}
```

Here the tool is named `s3_upload` instead of `s3upload`.